**I rebuilt our Docker image after changing the `anthropic` pin, and I don't trust the layer cache. How do I see what actually got installed?**

Run this inside the image:

```
python -c "import anthropic, httpx2; print(anthropic.__version__)"
```

It checks two things at once. The import confirms that both `anthropic` and `httpx2` load, where `httpx2` is the maintained fork of `httpx` that the `anthropic` Python SDK uses as its HTTP layer in 1.x. The print shows which SDK version the environment has, so a number starting with 0 means the old release is still there. The command is meant for an environment where 1.x has been installed, and it verifies the installation only. Your own code still needs `python -m compileall -q <scope>` and the project's type checker, if one is configured.